**What do `global`, `au` and `jp` mean in Bedrock model IDs?**

*Asked by a newcomer:* Claude model IDs on Amazon Bedrock start with little prefixes such as `global.` or `jp.`. What are they for?

**Answer:** The prefix picks the endpoint type on Bedrock's `bedrock-runtime` endpoint. There are two types. Global endpoints route dynamically for maximum availability, and the `global` prefix selects them, as in `global.anthropic.claude-opus-4-6-v1`. Regional endpoints guarantee that data is routed through specific geographic regions. Every prefix other than `global` is regional and takes its name from a geography: `au` means Australia and `jp` means Japan. Which types are on offer depends on the model, so check the API model IDs table for yours before choosing a prefix.